**Q: How much text comes back in the chat after a morning plant pulse, and where does the whole report end up?**

In the Claude for Manufacturing plugin, the morning-plant-pulse reply is a summary of about 150 words, 200 at most. It adds one line per day record with the record's key, `data_complete`, any gap, and whether it was stored. The full page goes on the dashboard or in a file. If the publish returns no URL, the page is saved as `pulse-output/operations-<site>-<YYYY-MM-DD>.html` and the reply names that path. The full page is printed in the reply only when no file can be written and nothing was published. A request that picks or skips sections is different: those sections go in the reply in full.